The iOS versioning reference in the Zoom plugin's video-sdk skill is a file titled "iOS Versioning and Compatibility" in the anthropics/knowledge-work-plugins repository. Under the heading "Package evidence", it records the Zoom Video SDK package for iOS as `zoom-video-sdk-iOS-2.5.0.zip`. It also notes the contents of that package's internal version file, which reads `v2.5.0(33006)`. The Zoom plugin itself is a partner-built Claude plugin for planning, building and debugging Zoom integrations.